Late in a sprint, an Android developer finds that her app's embedded meeting fails before any join request is sent, and she cannot tell whether setup or credentials are to blame. The Android Meeting SDK lifecycle guide in the partner-built Zoom plugin, part of Anthropic's knowledge-work-plugins repository, separates these into two failure domains with different causes. According to the guide, initialization errors stem from SDK state, app config or package conflicts. Auth/signature mismatches stem from an expired token, a role mismatch or a malformed payload. Initialization precedes authentication in the guide's sequence, so she can note which step failed. If initialization failed, she checks SDK state, app config and package conflicts. If authentication failed, she checks token expiry, the role and the payload's form.